**How to turn on programmatic tool calling (Messages API, Python)**

Programmatic tool calling lets Claude write a script that calls your tools. The code execution tool runs the script in a container, tool results go to the script, and Claude reads only the script's printed output. Setting it up takes four changes.

1. Add the code execution tool to the tools list.
2. On each tool that the script may call, set `allowed_callers` to name the code execution tool at version `code_execution_20260120` or later.
3. Read the container's ID from each response that stops for a tool call, and send it with the request that returns the tool results.
4. State the shape of each tool's result in its description, because the script has to parse it. For a timesheet tool: `Returns one engineer's hours for the month as JSON: {"name": str, "billable_hours": float, "utilization": float 0-1}`.

```python
CODE_EXECUTION = "code_execution_20260120"
TOOLS = [
    {"type": CODE_EXECUTION, "name": "code_execution"},
    {**LIST_EMPLOYEES, "allowed_callers": [CODE_EXECUTION]},
    {**GET_EMPLOYEE_HOURS, "allowed_callers": [CODE_EXECUTION]},
]

messages = [{"role": "user", "content": QUESTION}]
container = None
while True:
    resp = client.messages.create(
        model="claude-sonnet-5", max_tokens=4096,
        tools=TOOLS, messages=messages, container=container,
    )
    print(resp.usage.input_tokens, "input tokens")
    if resp.stop_reason not in ("tool_use", "pause_turn"):
        break
    container = resp.container.id
    messages.append({"role": "assistant", "content": resp.content})
    if resp.stop_reason == "tool_use":
        messages.append({"role": "user", "content": run_tools(resp)})
print("".join(b.text for b in resp.content if b.type == "text"))
```

`LIST_EMPLOYEES` and `GET_EMPLOYEE_HOURS` are your tool definitions, and `run_tools` is your own function that runs each tool call and returns the results. The container starts as `None`. The loop ends on any `stop_reason` other than `"tool_use"` or `"pause_turn"`. On `"pause_turn"` it adds no tool results; it sends the response back and continues.